**What exactly is a "sign-in connection," and does every Claude login create one?**

A sign-in connection is the link between a person and your app that signing in with Claude (in beta) makes when the sign-in includes the `offline_access` scope. Not every login creates one. A request for `openid email offline_access` makes a connection, and a request for `openid email` doesn't.

The difference shows up at revocation. With a connection, sending its newest refresh token, or the access token that came with it, ends the connection and all of its access and refresh tokens. With no connection, sending the access token ends only that token, and `revoked_connection_ids` in the response is empty.